**Can cost codes show up in Compliance API data for cloud sessions?**

*Our teams label their Cowork cloud sessions with a cost code. Can I get that label out of the Compliance API, and from which call?*

Yes. Those labels are tags. In eligible Claude Enterprise organizations, a user can tag a remote session (a session in the cloud) as long as they own it and it isn't part of a project. Both remote session endpoints include the tags in a `tags` object:

- `GET /v1/compliance/apps/sessions/remote`, which lists session metadata
- `GET /v1/compliance/apps/sessions/remote/{session_id}/messages`, which returns one transcript

The object is formatted the same way as the `tags` object on a chat. A tagged session carries something like this:

```json
"tags": {
  "cost_code": "CC-4410"
}
```